Each reviewed term in a vendor AI contract is written up so that a reader sees the contract's language, the team's stance and the remedy together. After the term's name and one rating from 🟢, 🟡, 🟠 or 🔴, "Vendor says" summarizes the contract, "Our position" gives the playbook's stance, and "Gap" states the specific delta or reads "Aligned". "Proposed fix" holds specific redline language or the words "escalate — outside fallback". This is the playbook comparison format of vendor-ai-review, a skill in Anthropic's claude-for-legal repository.